Eager for a quick win, a developer on an airline's baggage-policy assistant wants to jump straight to comparing Claude models against the team's scored test set. Verifying that the long policy text is reused between calls, and cleaning up the aging prompt, can wait until next sprint, he says.

In an eval-driven cost-reduction search, the steps have fixed positions, because running one later corrupts or wastes the steps in between. Step 0 is prompt-caching health, which gates the accuracy of every later cost measurement. Step 1 audits the existing prompt and request configuration, since dated prompt content and legacy request parameters corrupt every later comparison. Step 2 is the walk across models and effort levels.

Starting at Step 2 would leave him with cost figures from an unverified cache and model comparisons made under a dated prompt. He should work through Steps 0, 1 and 2 in order.